# Decision Guide: Which Work Should You Pilot in Claude Cowork?

Anthropic's guide "Deploying Claude across your organization" holds that every function has high-volume, information-dense, process-driven work, the kind that office agents such as Claude Cowork handle well. It suggests piloting first, then evaluating the results, then scaling. The questions below test a task against the guide's categories of good pilot candidates. A task may fit one or a few of them.

**Does it happen dozens of times a week and follow a knowable pattern?** Then it is high-volume, high-repetition work. Meeting prep docs and data pulls are examples.

**Is a person serving as the integration layer between systems?** That is information-dense synthesis, which covers pipeline reviews, regulatory monitoring and quarterly financial reports.

**Are other teams waiting on it?** Cross-functional tasks such as legal reviews of marketing blogs or creative briefs create bottlenecks. Speeding them up unblocks everyone downstream.

**Do only your best people do it well, because of a process that nobody wrote down?** This is expertise-dependent but process-driven work, such as business reviews, specialized recruiting screens or product briefs.

**Are you unsure where to start?** The guide's advice is to ask Claude. Point Claude Cowork at the department's recent intake, whether that is tickets, requests, email volume or whatever system holds the queue. Ask it to categorize the work and tell you where the time goes. The exercise is itself a Level 1 task, the guide's term for handing Claude a real folder of work and getting a finished deliverable back. Anthropic's Legal team did this with 742 Jira tickets, and the analysis reshaped how the team structures intake.